The policy-starter skill, in the ai-governance-legal plugin of Anthropic's claude-for-legal repository, decides between two kinds of job by checking `## AI policy commitments` in the practice profile, the heading that records what a prior or current AI policy already says. When it is populated, the job is an update: Claude treats the existing policy as the base and proposes changes to it. When it is empty, Claude writes a first-cut draft.